**How to log failed Claude API calls from Go**

A useful failure log for a Go service that calls the Claude API records two things: which HTTP status came back, and which request it belonged to. The Go SDK puts both on one error type, and three steps get them out.

First, declare a variable of type `*anthropic.Error`. No per-status class needs to be chosen, because the Go SDK uses this single type for every non-2xx response. A 404, a 429 and a 500 all arrive as the same type.

Second, pass the returned `err` and the address of that variable to `errors.As` from the standard library. When the call returns true, the variable holds the unwrapped API error.

Third, read the two fields. `apierr.StatusCode` is the HTTP status, and `apierr.RequestID` identifies the request. Log them, then switch on the status to decide what happens next.

```go
_, err := client.Messages.New(ctx, params)
if err != nil {
    var apierr *anthropic.Error
    if errors.As(err, &apierr) {
        log.Printf("claude status=%v request=%v", apierr.StatusCode, apierr.RequestID)
        switch apierr.StatusCode {
        case 404:
            // bad model ID or resource
        case 429:
            // back off and retry
        default:
            // other API error
        }
    } else {
        log.Printf("claude transport error: %v", err)
    }
}
```

Both fields are read inside the `errors.As` branch, since only there has `apierr` been filled in. The 429 case needs one caution: a 429 usually means too many requests and can be retried, but a 429 caused by a monthly spend cap is not retryable. A 404 is never retryable, and it can mean an unknown endpoint or a model that is not found or not available to your organization.